A prompt chain is a series of prompts sent to Claude in place of one large prompt, with each prompt in the series responsible for one smaller, consistent subtask. Developers on Claude Platform choose it when a task is complex and the output has to stay consistent. For instance, a competitor analysis could be split so that one prompt writes the overview, another fills in strengths and weaknesses, and a third proposes a strategic response.